The domains a container may reach under a `limited` network policy are reported as a list of strings by the Anthropic Terraform provider. That list is read from the `anthropic_beta_environments` data source, inside the networking settings of an Anthropic Cloud environment at `items.config.cloud.networking.limited`. Next to two Boolean permissions there, the domain list is the attribute called `allowed_hosts`.